New to his team, Idris can't predict when Claude will look at his work. It reviewed his pull request on opening in one repository, and in another it also came back after each commit.

The timing depends on how Code Review, the managed service for GitHub pull requests, is set for each repository. In a repository set to **Once after PR creation** or **After every push**, a review starts when Idris opens or reopens a pull request, or marks a draft ready for review. A push starts a review in a repository set to **After every push**, or on a pull request subscribed with the comment `@claude review always`.

If the pull request still adds and removes the same lines after a push, Code Review can keep the earlier result instead. Automatic reviews skip drafts and pull requests from forks.